A cell biologist keeps deciding file by file what to show an AI tool and wants it written down once. AI Fluency for Scientists (beta) on Claude Academy has him draft personal rules in a claude.ai chat:

```
I'm a [your role] and my work focuses on [your research area]. List the kinds of material I probably handle. For each one, suggest whether to share it with an AI tool, change it first, ask first, or not share it, based on three questions: whose is it, could it identify a person, and does my agreement with the tool cover it?

Let me correct the list. Then give it to me as a file called “sharing rules” that I can download.
```

He corrects the list and downloads the file. Claude doesn't know his institution's policy, so he marks anything uncertain as "ask first."